# Decision guide: can my model run background compaction here?

Pick the model first, then test it against the platform. Background (async) compaction is a Messages API beta, enabled with `compact-2026-09-04`, that summarizes a conversation without pausing it. Four platforms show how far model support varies.

| Family | Claude API | Claude Platform on AWS | Amazon Bedrock | Microsoft Foundry (hosted on Azure) |
| --- | --- | --- | --- | --- |
| Claude Fable | 5.2, 5.1, 5 | 5.2, 5.1, 5 | 5.1, 5 | none |
| Claude Mythos | 5.2, 5.1, 5, Preview | none | 5.1, 5 | none |
| Claude Opus | 5.6, 5.5, 5, 4.8, 4.7, 4.6 | 5.6, 5.5, 5, 4.8, 4.7, 4.6 | 5.5, 5, 4.8, 4.7 | 5.5, 5, 4.8 |
| Claude Sonnet | 5.6, 5.5, 5, 4.6 | 5.6, 5.5, 5, 4.6 | 5.5, 5 | 5.6, 5.5, 5 |
| Claude Haiku | 5.5 | 5.5 | 5.5 | 5.5 |

**You need Claude Mythos Preview.** Use the Claude API, the single platform that lists it for this feature.

**You need another Mythos model.** Rule out Claude Platform on AWS and Foundry hosted on Azure. Amazon Bedrock offers Mythos 5.1 and Mythos 5.

**You need Claude Opus 5.6.** Among these four, the Claude API and Claude Platform on AWS list it.

**You need one model for all four.** Opus 5.5, Opus 5, Opus 4.8, Sonnet 5.5, Sonnet 5 and Haiku 5.5 appear in every column.

Two names invite confusion. The Amazon Bedrock column does not describe Amazon Bedrock (bedrock-runtime), whose models differ, and Foundry hosted on Anthropic supports more models than the Azure-hosted column shows.